**Predictable approval or case-by-case handling on Bedrock**

A client that expects to see every tool call before it executes needs a rule under which each call pauses for approval. In Claude Managed Agents on Amazon Bedrock, which is in beta, that rule is the `always_ask` permission policy. The alternative gives no such guarantee: one call might go ahead with nobody approving it, another might be held for your decision, and a third might be refused outright. Running, waiting and denial are the three possible outcomes of the policy named `auto`.